# Anatomy of a tool docstring

In FastMCP, the high-level framework in the official MCP (Model Context Protocol) Python SDK, tool descriptions are generated from function signatures and docstrings. The Python MCP server guide in Anthropic's mcp-builder skill (anthropics/skills) requires a comprehensive docstring with explicit type information on every tool. Its sample, for `search_users`, has five parts.

**Summary.** The opening says that the tool searches users by name, email or team. It also sets a boundary: "It does NOT create or modify users, only searches existing ones."

**Args.** Each validated input is listed with its type, and with examples, range and default where relevant:

```
- query (str): Search string to match against names/emails (e.g., "john", "@example.com", "team:marketing")
- limit (Optional[int]): Maximum results to return, between 1-100 (default: 20)
- offset (Optional[int]): Number of results to skip for pagination (default: 0)
```

These values agree with the guide's Pydantic pagination input for list tools, where `limit` has `default=20, ge=1, le=100` and `offset` has `default=0, ge=0`.

**Returns.** The full success schema appears with a type and a comment per field. It covers `total`, `count`, `offset` and a `users` list whose entries hold `id`, `name`, `email` and an optional `team`. Error responses are given as `"Error: <error message>"` or `"No users found matching '<query>'"`.

**Examples.** "Use when" lines translate requests into parameters, so "Find all marketing team members" becomes `query="team:marketing"`. "Don't use when" lines redirect to a sibling tool: `example_create_user` for creating a user, and `example_get_user` for full details from a known user ID.

**Error Handling.** The last part notes that the Pydantic model handles input validation errors. It lists "Error: Rate limit exceeded" for status 429, "Error: Invalid API authentication" for an invalid API key (401), and the no-results message.